**Q: Two things on my list: a leftover question on how Claude API pricing works, and a request to trial the API for a company-wide evaluation. Same inbox for both?**

They go to different teams. Send the pricing question to support@anthropic.com, which is the address for additional questions about Claude API pricing. Take the trial request to Anthropic sales through claude.com/contact-sales, because a trial for an enterprise evaluation is discussed with the sales team. You can't start one on your own, since the Claude API offers no self-serve trial and no free tier. Should the evaluation lead to enterprise pricing, such as custom rate limits or volume discounts, that conversation is also with sales, at sales@anthropic.com.